**Planning a desktop automation tool: Claude Mythos 5.2, Amazon Bedrock, and the SDK classes that hook computer use up to my own machine. Any red flags in that stack?**

One large one. Anthropic's docs don't list Claude Mythos 5.2 on Bedrock for the SDK classes that connect computer use to your own desktop. The classes that connect browser use to your own browser are unlisted for it too, and swapping to Claude Fable 5.2 doesn't help, since neither model is listed on Bedrock for either kind.

Don't build on the assumption that they work. Both models are served on Bedrock only through `bedrock-runtime`, so general Bedrock support is no guide. Consider the first-party Claude API surface or a different approach.